A researcher who wants to build a custom single-cell workflow in Python can import ready-made functions from the scvi-tools skill of Anthropic's bio-research plugin (repository anthropics/knowledge-work-plugins on GitHub). Seven functions are available for this: `prepare_adata()`, `auto_select_model()`, `train_scvi()`, `quick_clustering()`, `evaluate_integration()`, `get_marker_genes()` and `save_results()`. All of them live in one file of the skill, `scripts/model_utils.py`.